# Review of a draft runbook: auditing a Claude Desktop deployment

A team drafted this runbook for the Enterprise Admin Console. It covers the audit log export and the Activity Feed, which is the Compliance API's audit record.

```text
A. Export audit logs
   1. Turn on the Compliance API switch and create an API key.
   2. Any admin opens Organization settings > API and exports the last 12 months.
B. Enable the Activity Feed
   1. An Owner turns on the Compliance API switch.
   2. Create a key.
```

**A1: delete this step.** The export needs neither the **Compliance API** switch nor an API key.

**A2: the role, page, and range are wrong.** A member with the Owner or Primary Owner role runs the export. It starts at **Organization settings > Desktop 3P > Telemetry & updates** with **Export logs** under **Compliance**. The dates must fall within the past 180 days, and clicking **Export** finishes the request. Add that the result is a zipped CSV file of events such as invitations, role changes, and group changes, that its emailed link expires after 24 hours, and that it omits some changes, such as new API keys.

**B1: name the Primary Owner.** The Primary Owner switches to the deployment's organization, goes to **Organization settings > API** (https://claude.ai/admin-settings/api-access), and turns on the switch. Insert an earlier step to check what the Compliance API captures in your other organizations, since recording starts in every organization under the same parent organization.

**B2: state the scope.** The key needs `read:compliance_activities`.